The prefix check test finds history edits that were missed while migrating Messages API code to Claude Opus 5.6. These edits matter because Claude Opus 5.6 requires `system`, `tools`, and earlier messages to be unchanged when a thinking block is sent back. Run the test on Claude Opus 5.6. A Claude Opus 5.5 app can start testing on its current model, but that run doesn't cover MCP tool lists or progress updates (the `thinking` blocks holding text between tool calls).